Giving a sub-agent a trimmed tool list, a reworded system prompt or another model costs it all access to the parent's prompt cache on the Claude API. Summarization and compaction calls miss in the same way when they reconstruct any of those fields differently. To keep the cache hit, the side call reuses `system`, `tools` and `model` unchanged and appends its instruction last:

```json
"messages": [...history, {"role": "user", "content": "Summarize the work so far."}]
```

Side calls of this kind are fork operations, and they must reuse the parent's exact prefix.